A teaching assistant is preparing a whiteboard demo of how two search result lists get merged. With the usual constant in the formula, his three example scores all come out as small, similar decimals, and students can't see at a glance which passage won.

He is demonstrating Reciprocal Rank Fusion (RRF), the merging method in the hybrid search pipeline of Claude Academy's "Claude with Amazon Bedrock" course. Its formula is `RRF_score(d) = Σ(1 / (k + rank_i(d)))`, where `rank_i(d)` is the rank of document `d` in the i-th ranking system. The constant `k` is typically 60, but a value of 1 works well for clearer results. With `k` set to 1, the course's worked example gives scores of 0.833, 0.75 and 0.583, which are easy to tell apart. He can use 1 on the whiteboard and mention 60 as the typical value.